Tonight's upgrade window at a municipal parking app opens at midnight, and the on-call engineer plans to assume that the ticket-dispute agents are quiet by then. Self-hosted Claude Managed Agents offers a direct check, and the procedure is the same on Kubernetes and on Docker Compose.

First, stop the app's clients from sending messages. Next, open a second terminal that points to your own server and list the sessions that are still active:

```bash
ant beta:sessions list --status running
```

Repeat the command until no session is running. If one session doesn't finish, interrupt the agent. This draining step comes at the start of the maintenance window, before you stop any sandbox, and the server stays up while you do it.